**Adding repetitions after the budget was approved**

A developer gets approval for an eval of a Claude-powered app at 80 cases with 2 repetitions each, then decides on 3 repetitions. The earlier approval no longer covers the run, so a new estimate has to be calculated and shown. Adding or removing cases has the same effect, because a cost estimate is tied to the case count and rep count in its formula. The projection is also temporary: when the full run finishes, the measured cost takes its place.